Whether an inventory rule on Tres Finance should filter on a wallet or on an asset class depends on how the organization tracks inventory. An organization tracking each asset across all of its holdings keys those rules on asset_class and puts no wallet condition on them at all; this is `by_asset` mode. One tracking inventory wallet by wallet keys them on the wallet; this is `by_wallet` mode, which `cost_basis_by_internal_account: True` also signals. The distinction is drawn in Step 2 of the TRES Finance plugin's `tres-erp-rule-suggestions` skill.